**`mcp_toolset` with `#add_tools` (Anthropic Ruby SDK)**

An `mcp_toolset` definition can be passed to `#add_tools`, the method of the Anthropic Ruby SDK's beta tool runner (`client.beta.messages.tool_runner`) that adds tools mid-conversation under the `inline-tools-2026-09-15` beta. The definition is not sufficient alone: its MCP server also has to be listed in `mcp_servers:`. Calling `#add_tools` does not change `mcp_servers:`, so listing the server is left to you.